**Q: Which Compliance API update shows a change to whether Claude can join meetings with outsiders?**

That is `claude_meetings_external_guests_enabled`. It records a change to the organization setting that lets Claude join meetings that include people from outside the organization.

You find it in the response of the Claude Compliance API endpoint `GET /v1/compliance/activities`, as an entry in the `updates` array of a `ClaudeOrganizationSettingsUpdated` activity. Its `previous_value` and `current_value` give the setting before and after the change, and each is an optional boolean that may be null:

```json
{
  "type": "claude_meetings_external_guests_enabled",
  "previous_value": true,
  "current_value": false
}
```

Don't confuse it with `claude_meetings_enabled`, which covers the Claude Meetings setting that lets members add Claude to their meetings.